**Q: I'm new to this. If my agent saves notes and loads them again later, how would I ever tell that someone tampered with them?**

Anthropic's Zero Trust for AI Agents guide addresses this with context integrity validation, which means checking persisted agent context before the agent uses it. Two mechanisms do the work. Cryptographic hashes detect unauthorized modification, so they reveal whether a stored item has been changed. Source attribution tracks where each memory element originated, so you can tell which saved items came from where. The guide says that the two together enable an organization to identify tampering and to quarantine memories derived from untrusted sources.